**Sideloading a Claude Office add-in manifest**

Sideloading means pointing Office directly at a local manifest file instead of deploying it through M365 Admin Center. The debug command of Anthropic's claude-for-msft-365-install plugin offers it as a way to iterate on the Claude Office add-in's manifest without the 24–72 hour cache wait that comes with Admin Center deployment. Its scope is narrow: it is per-user and per-machine, it does not touch tenant deployment, and it exists so that a customer can debug and iterate on their own computer.